A furniture retailer's product-question widget is backed by a server with no identity provider. The server calls the Claude API with an ownerless secret, and the lead developer wants an orderly plan for changing it.

The secret is a legacy workspace key. Replacing one with a personal or service account key on Claude Platform takes four steps:

1. **Decide the key type.** A personal key suits a tool that only you run; a service account key suits a shared or unattended workload such as this server.
2. **Create the new key.** Scope it to the old key's workspace unless more than one is needed. An organization admin creates service account keys.
3. **Deploy the new key** wherever the server reads the old one, usually `ANTHROPIC_API_KEY` or a secrets manager entry. Organization-scoped keys also need the `anthropic-workspace-id` header.
4. **Retire the old key.** Disable it, confirm that requests succeed, then delete it.